**Q: I'm new to the Claude Messages API. Am I right that message content can just be a plain string, and doesn't always have to be a list of blocks?**

Yes, that's right. The type that describes message content in the Claude Messages API is `MessageContentParam`, and it accepts one of two forms: a string, or an array of `ContentBlockParam` objects. A string is simply text. The array form holds content blocks, and `ContentBlockParam` is itself a union of 16 block types, among them `TextBlockParam`, `ImageBlockParam` and `DocumentBlockParam`. Anthropic's reference writes the definition as `MessageContentParam = string or array of ContentBlockParam`, so both a bare string and a list of blocks match the type.